Plugins in Claude Tag (the second generation of the Claude app in Slack) are packages of skills for a tool or process, and they are added by an Owner or a Claude Tag admin. A Claude Tag admin is a member whose custom role includes the **Claude Tag Admin** permission, available on the Enterprise plan. The plugin can go into a bundle, which is a named set of connectors, repositories, allowed domains, plugins, and instructions. It can also be attached directly to all of Slack, to a workspace, or to a channel.